# Glossary: Named Tools and Terms in Claude for Financial Advisors Connectors

Anthropic's Claude for Financial Advisors adds connectors, which let Claude access providers' systems. The new ones bring in the CRM (customer relationship management system), custodian, portfolio reporting, financial planning software, estate tools and meeting capture that advisors rely on. The entries below cover planning, tax and alternative investment connectors.

**55ip.** The name attached to the J.P. Morgan Asset Management connector. It brings tax transition technology to Claude, letting an advisor assess the tax impact of shifting a client's holdings into a new portfolio.

**CAIS.** A provider of an alternative investment platform that opens to advisors in Claude. Advisors use it to query fund data, review the performance of managers and funds, and view public and private holdings for a client side by side.

**iCapital.** A connector for a client's alternative investment holdings. It shows NAV (net asset value), commitments, unfunded capital, recent capital activity and performance.

**MoneyGuide.** The origin of the financial plan snapshot that the Envestnet connector provides.

**Strategic Advice Manager.** Conquest Planning's planning engine. Inside Claude, it lets advisors build new client plans, review and apply strategies, update plans that already exist and prepare for client meetings, all in one place.

**Tamarac.** The accounts and households that advisors can summarize in natural language through the Envestnet connector.

Two of these connectors involve financial plans in different ways. Envestnet offers a snapshot of a plan from MoneyGuide, whereas Conquest Planning is described as supporting the creation and updating of plans.